**What passing grant tests leave unproven**

Seeing `invalid_grant` and `invalid_scope` come back doesn't show that an authorization server makes every check on workload authorization grants from a self-hosted Claude Managed Agents deployment. Checks such as `typ`, `jti` and `resource` still need confirming in configuration, and the signature must be what stops a self-signed grant or client assertion. Those two errors are the expected results of the operator's tests, whose coverage ends at `agent_id` and `scope`.